Dara maintains a Python MCP server for a team chat app. Some of its tools only read messages and one deletes channels, yet all were registered with an empty `@mcp.tool()` call. Before release, she checks them against the Tool Configuration checklist in the mcp-builder skill's Python MCP guide (anthropics/skills repository).

That checklist requires every tool to provide both `name` and `annotations` in its decorator. It also requires the four annotations to be set correctly: `readOnlyHint`, `destructiveHint`, `idempotentHint` and `openWorldHint`. Dara must fill these in for each tool so they match what it does. The guide's registration pattern shows where they go:

```python
@mcp.tool(name="tool_name", annotations={...})
async def tool_function(params: InputModel) -> str:
    # Implementation
    pass
```

For names, the guide favors snake_case with the service included, such as "slack_send_message".